**Will `ant beta:worker poll` make its own working directory?**

*Trying a local worker against self-hosted Claude Managed Agents. `~/cma-workspace` doesn't exist yet.*

It won't, so create the directory first. In a new shell without `ANTHROPIC_API_KEY`, run the three `export` lines from `cma-server-admin bootstrap`. Then use these commands in place of the start command that bootstrap printed:

```bash
mkdir -p "$HOME/cma-workspace" "$HOME/.config/cma"
cat > "$HOME/.config/cma/worker.inputrc" <<'EOF'
$include /etc/inputrc
set disable-completion on
EOF
histchars= HISTFILE=/dev/null INPUTRC="$HOME/.config/cma/worker.inputrc" \
  ant beta:worker poll --workdir "$HOME/cma-workspace"
```

The `mkdir` line creates both the working directory and the folder for the inputrc file. The variables in front of `ant` make the shell behind the worker's `bash` tool run commands as the agent wrote them. Use this worker for a local experiment and nothing else, preferably on a disposable machine, since the agent's commands can read everything that you can.